**`amount` and `currency` requirements**

`amount` and `currency` are the two parts of `max_list_cost` in a Claude Managed Agents (beta) budget. A request gets a 400 error when `amount` is not a whole number of cents (such as `"25.00"`), when it is zero, or when it is negative. Any `currency` other than `USD` is rejected the same way. A valid $25 cap looks like this:

```json
{ "type": "limit", "max_list_cost": { "amount": "2500", "currency": "USD" } }
```